**I chose `"summarized"` thinking. Why isn't it always live?**

*I expected a running feed of Claude's raw reasoning. On one model it trickles in, and on another it shows up late.*

Two corrections apply. First, with the thinking display setting at `"summarized"`, the `thinking_delta` events in a Messages API stream carry a summary of Claude's reasoning. Second, the timing depends on the model: the summary either streams while Claude thinks or arrives after the reasoning ends. Both patterns you saw are valid, so a UI that works across models should handle a live summary and a late one. On Claude 4.7 and later models and Claude Mythos Preview, `"summarized"` has to be selected, because the default there is `"omitted"`, which sends no thinking text.